# Questions and answers: your chats after the Claude Haiku 4.5 removal

**When did this happen?**
Anthropic announced on October 15, 2026 that Claude Haiku 4.5 would leave the model selector, the control for choosing which model responds. The removal took effect on October 29, 2026, for chat, Claude Cowork, and Claude Design on the Free, Pro, and Max plans.

**Were my Haiku 4.5 conversations erased?**
No. Chats that you had with Haiku 4.5 remained in your account, and nothing was deleted when the model was removed.

**Which model replies if I send a new message in one of those chats?**
On the Free, Pro, and Max plans, Claude Haiku 5.5 responds when you continue a Haiku 4.5 chat after October 29, 2026.

**Do I have to stay on Haiku 5.5 in that chat?**
You do not. You are free to move to a different model whenever you like, although Haiku 4.5 itself is no longer among the choices on the Free, Pro, and Max plans.

**How do I keep my own copy of these conversations?**
Export your Claude data. This is the way to hold a copy of your chats, those made with Haiku 4.5 included, and it is available at any time.